The tunnel's page for a Claude Enterprise MCP tunnel opens from **Organization settings > Tunnels** in claude.ai (https://claude.ai/admin-settings/tunnels), and the person who opens it is an Owner or Primary Owner. Every connect token and certificate authority (CA) listed there has a three-dot menu containing **Revoke**. Since the tunnel can hold more than one token and more than one CA, get the new credential deployed before the old one is revoked.